**Which security programs does Anthropic list for Claude?**

*Security researcher here. I assumed Anthropic only had a bug bounty. Is that all?*

No, the bounty is one of three security programs named in the Safeguards collection of the Claude Help Center:

- **Model Safety Bug Bounty Program**, which has an article under that name.
- **Cyber Verification Program**, covered by a main article and by a separate one, "Cyber Verification Program Security Requirements".
- **Anthropic Cyber Defender Program**, covered by "Anthropic Cyber Defender Program Requirements".

The two cyber programs have similar names, but each has a requirements article of its own, so check which program you mean before reading. The Safeguards collection also holds an article titled "Public vulnerability reporting", which is listed separately from the bug bounty.